`breakdown-to-next-report` is a skill in Claude for Manufacturing, a plugin in Anthropic's anthropics/claude-plugins-official GitHub repository. The plugin numbers it Chain 4, and it runs two other skills in sequence: `breakdown-diagnosis` first, then `daily-production-report`. When a machine goes down, the chain diagnoses the failure and folds the diagnosis, together with the downtime it caused, into the downtime log and exceptions of the next morning's production report. The plugin's README describes Claude for Manufacturing as a reference implementation that is not actively maintained or monitored.